**Choosing a working directory for an srt session on Windows**

With a user-profile read grant recorded, Anthropic Sandbox Runtime on Windows (alpha) will not accept the profile directory or `AppData` as a session's working directory, nor any directory that holds an excluded path. The project's own directory is an example of the narrower choice needed. The working directory is a write root, and a write root also gives read access through a grant that persists from one session to the next. Hence `allowWrite` entries face the same exclusion check as `filesystem.allowRead` entries.